Dropped thinking blocks are what the API produces when a conversation moves from Claude Fable 5.2 to a model that can't read them. Three events can trigger the move: a router switch, a client-side retry, or a classifier refusal fallback, which re-runs a declined request on another model. The API removes the unreadable blocks, the request succeeds with no error, and the input tokens for those blocks aren't billed.